A bucket that already receives data from a different workspace calls for the EFS setup guide's "Check your setup" procedure. A bucket held by the customer calls for the linked workspace check. In these two situations, a platform offering Enterprise Frontier Safeguards (EFS) on Claude Platform replaces the usual verification of looking for new objects under `slab/` or `safeguards-data/slab/` in its own bucket.